To track consumption and spending on Claude Models on Google Cloud (Anthropic managed), choose between viewing the data and querying it. For viewing, open the Claude Console and look at its **Usage** page and its **Cost** page. For querying from code, such as feeding an internal report, call the Usage and Cost Analytics API (beta).